**`anthropic-version` and `anthropic-workspace-id` on Download File**

`anthropic-version` and `anthropic-workspace-id` are the two headers listed for the Claude API's Download File endpoint, `GET /v1/files/{file_id}/content`. Both take a string, and both are optional. The curl examples for the endpoint set `anthropic-version` to `2026-10-21`. The example for Claude Platform on AWS also sends `anthropic-workspace-id`, with the value of the environment variable `$ANTHROPIC_AWS_WORKSPACE_ID`.